"Nobody else seems to have this problem," a developer at a museum audio-guide company tells a colleague. Their C# tool, which has Claude write exhibit scripts, uses the Anthropic C# SDK in an unusual way, and it behaved differently after a minor update of the `Anthropic` NuGet package. He had assumed that only a new major version could be incompatible.

The package generally follows SemVer conventions, under which the major number signals breaking changes, but it has exceptions. One is that a backward-incompatible change may ship in a minor version when it isn't expected to impact the vast majority of users in practice. An application with uncommon usage can fall into the affected minority. The other exception covers technically public internals that aren't intended or documented for external use.

He adds a test for the unusual code path and runs it on every SDK upgrade, minor ones included.